A developer who has put a knowledge base and a response format into a prompt may want to confirm that Claude knows how to use them. The sample reply in Anthropic's IT support example poses a forgotten-password question and a working-from-home question, then answers each inside `<response>` tags citing the matching entry. That check came from asking Claude to write test questions for itself and answer them using the knowledge base.